A pull request on a ski rental sizing tool removes one line from the PHP call to Claude Sonnet 5.6, and the reviewer objects. She believes that the line is what makes the model reason about boot and binding choices before it replies, and she wants it restored.

Both versions behave the same way. Claude Sonnet 5.6, like Claude Opus 5.6 and Claude Opus 5.5, always thinks, so a request through the Anthropic PHP SDK needs no `thinking:` argument. The deleted line was `thinking: ['type' => 'adaptive']`, which selects adaptive thinking, the mode where Claude decides when and how much to think. These three models accept that value and treat it as equivalent to leaving the argument out.

The same holds for this Claude Opus 5.6 request, which thinks with no extra argument:

```php
$message = $client->messages->create(
    model: 'claude-opus-5-6',
    maxTokens: 16000,
    messages: [
        ['role' => 'user', 'content' => 'Suggest a ski length for a beginner, 172 cm tall.'],
    ],
);
```